**Q: Which field tells me what version of a plugin our members are actually getting?**

Read `served_version_id`. On the `BetaPlugin` object in the Plugins API (available to Claude Enterprise organizations only), this string identifies the version that claude.ai serves to members. A Plugin object also carries `latest_version_id`, which names the newest version, and the two can hold different IDs, as in this excerpt of a Create Plugin (`POST /v1/organizations/plugins`) response:

```json
{
  "latest_version_id": "pluginver_01KaZmQpRsTuVwXyZ2b4c6d8",
  "served_version_id": "pluginver_01K9wPcHd4Rm2Tx8Vq6Ln3Sb"
}
```

Members of this organization get the version ending in `Ln3Sb`. The object's `description` and `display_name` describe that served version too.